From a shell, an administrator of a Claude Enterprise organization can look up an RBAC Group's Claude Code managed settings by sending an organization-level Admin API key, scoped `read:claude_code_managed_settings`, as a bearer token along with the required beta header:

```bash
curl https://api.anthropic.com/v1/organizations/claude_code/managed_settings/rbac_groups/$RBAC_GROUP_ID \
    -H 'anthropic-version: 2026-10-21' \
    -H 'anthropic-beta: ce-claude-code-managed-settings-2026-10-06' \
    -H "Authorization: Bearer $ANTHROPIC_API_KEY"
```

The variables hold the key and the group's ID. This curl command calls the Get RBAC Group Claude Code Managed Settings endpoint of the Claude API, which is in beta and unavailable outside Claude Enterprise.